**`feedback.json` in an Agent Skill eval workspace**

`feedback.json` is an example of how to save human review feedback when evaluating an Agent Skill. It sits in the eval workspace alongside the eval directories and maps each eval (test case) name to the reviewer's comment:

```json
{
  "eval-top-months-chart": "The chart is missing axis labels and the months are in alphabetical order instead of chronological.",
  "eval-clean-missing-emails": ""
}
```

An empty string has a meaning of its own: the output looked fine, so that test case passed the review.